`GET /api/v2/pages` is the Confluence Cloud v2 endpoint that lists all pages, as documented in the confluence-api skill of Anthropic's claude-tag-plugins repository. Its parameters are `id` (comma-separated), `space-id`, `status`, `title`, `body-format`, `sort`, `cursor` and `limit`. The `status` values are `current`, `archived`, `deleted` and `trashed`. Sorting accepts `id`, `created-date`, `modified-date` or `title`, and a leading `-` reverses it to descending order. The largest allowed `limit` is 250.

```
GET /api/v2/pages?status=current&sort=-modified-date&limit=250
```